**Q: Can Claude Code in the terminal actually run and click around in an app it just wrote, or does it stop at the code?**

It can go past the code. The Claude Code CLI has a feature called computer use, which lets Claude open apps, click, type, and see your screen on macOS, working on your machine the way you would. Claude can write a Swift app, compile it, launch it, click through every button, and screenshot the result, all in the conversation where it wrote the code.

In the CLI, computer use needs macOS 14 or later and an interactive session, and it is off until you enable it. It is available on Pro, Max, and Ultra plans, and in public beta on Team and Enterprise plans.